Adding words to a prompt sometimes lowers a Claude API bill. Picture 490 tokens of instructions sent many times to Claude Opus 5.6, whose caching minimum is 512 tokens: every request pays regular input prices because nothing is cached. Extended past the threshold, the same instructions become cacheable, and repeat requests can be served much more cheaply than uncached input. The idea suits prompts that are both frequently reused and just under the minimum, and the saving comes from cache reads.